**Q: As I understand it, `sandbox_egress_restricted` is the only way a call to approve a spend limit increase can fail. So my script only has to catch that one, right?**

No. `sandbox_egress_restricted` (HTTP status 403) is the only error code specific to the Claude API's beta Approve Spend Limit Increase Request endpoint, `POST /v1/organizations/spend_limit_increase_requests/{spend_limit_increase_request_id}/approve`, but it is not the only possible failure. Any Claude API method can also return the general HTTP errors, and the approve endpoint is no exception.

Give the script two paths: one that checks `error.details.error_code` in the response body for `sandbox_egress_restricted`, and one that handles the general HTTP errors.